Dozens of tickets are due to ship this month at a retail software company, and the general counsel has time for perhaps a handful. She asks how an automated check decides which ones reach her team.

The launch-watcher agent, from the product-legal plugin in Anthropic's claude-for-legal repository, runs a lightweight version of `is-this-a-problem`, the plugin's fast triage, against each ticket's title and description. It then filters. A ticket is surfaced only if it matches a "usually requires work" or "usually blocks" pattern in the calibration table, which records what tends to stop a launch at that particular company, or if it mentions one of the agent's trigger keywords for privacy or AI governance. The filtered list is then posted to the channel. The aim of this filtering is to show counsel the launches that actually need a look.